# Local mode and the HIPAA configuration in Claude Enterprise

A Business Associate Agreement (BAA) with Anthropic determines which services an organization can use to process protected health information (PHI). For Claude Code and Claude Cowork, the mechanism that extends the agreement is the HIPAA configuration, an organization setting in Claude Enterprise. Applying it brings Claude Code (local mode) and Cowork (local mode) under the organization's BAA.

"Local mode" has a narrow meaning. It refers to a session that runs on a member's own computer in one of three places:

1. Claude Code in the terminal
2. Claude Code in the Code tab of Claude Desktop
3. Cowork in Claude Desktop

Running on a member's computer is not enough to qualify. The Claude Code extensions for VS Code and JetBrains also run there, and their sessions do get the HIPAA configuration, yet the BAA doesn't cover them. For Claude Code, local mode includes only the terminal and the Code tab.

Cowork in Claude Desktop shows how much depends on the setting. It counts as an Eligible Service, meaning a service covered under the BAA, when the HIPAA configuration is applied to Claude Code (local mode) and Cowork (local mode), and that coverage holds for versions of the BAA accepted after 12/2/25. In an organization that hasn't applied the configuration, Cowork in Claude Desktop is available to use but is not covered.

An organization that needs the contractual list of Eligible Services finds it in the Implementation Guide for HIPAA Entities, which is on the Anthropic Trust Center.